The security center in Claude Enterprise, a beta page in Organization settings, lists an organization's security controls, meaning the individual security settings for Claude. Each control appears with its current value and a link to the setting where it can be changed. A recommended value is shown as well, but only where there is one.